Under `/workspace`, in a directory named after the repository: that is where Claude Managed Agents (beta) puts a GitHub clone by default. The pattern is `/workspace/<repo-name>`, so a repo called `billing` ends up at `/workspace/billing` in the session container. When the agent's scripts expect the code somewhere else, the `github_repository` resource can name another location through its optional `mount_path` field.